**Where a vault credential's secret lives on a self-hosted server**

Two locations are possible for the secret of a vault credential on self-hosted Claude Managed Agents. The default is the server's database. The alternative is a secret manager that you operate, in which case the database record shrinks to a reference and the value sits under a name prefix set aside for the server. The server writes there for each new credential. The switch between the two is a section of the settings file named `secret_store`: when it is present, new secrets go to the secret manager.